# Troubleshooting: Claude Code Says You Hit a Session, Weekly, Opus, or Sonnet Limit

**Applies to:** Claude Code on a subscription plan.

**Symptom 1:** Claude Code shows "You've hit your session limit" or "You've hit your weekly limit".

*Cause.* You have used up a seat-based usage window on your plan. The message states when the window resets.

*What will not help.* Changing models with `/model` does not restore access, because this window is shared across all models.

*What you can do in the meantime:*

- Run `/usage-credits` to manage usage credits or to request them.
- On Claude Code v2.1.234 or later, wait and let the interrupted task continue automatically after the reset. In some cases Claude Code begins that wait by itself, and in others you select it from `/rate-limit-options`.

If your organization deploys managed settings, which are settings an administrator delivers to developers' installations, the `autoContinueAtUsageLimit` setting controls whether Claude Code starts the wait on its own.

**Symptom 2:** Claude Code shows "You've hit your Opus limit" or "You've hit your Sonnet limit".

*Cause.* This limit is specific to one model family.

*Fix.* Run `/model` and select a model outside the family that the message names. After the Opus message, for example, a Sonnet model lets you keep working, while a different Opus model is still inside the limited family.

**Telling them apart.** Look at the word before "limit". "Session" or "weekly" means every model is affected, and "Opus" or "Sonnet" means a switch to another family gets you going again.